Engineers at a logistics firm run Claude Code through Microsoft Foundry. Their IT team set up connectors in Claude Desktop, and Mei, a backend developer, wants those in Claude Code too. She would also like the desktop commands that she has seen other people use.

Claude Code 2.1.359 (January 5, 2027) added both for Amazon Bedrock, Google Cloud, Microsoft Foundry and LLM gateways. The connectors that an organization set up in Claude Desktop were added to Claude Code when both use the same provider account. The `/desktop` command and its command-line form also became available:

```
claude --desktop
```

These two commands carry an additional condition: Claude Desktop must be on the same computer and use the same provider account. Mei should therefore confirm that Claude Desktop on her workstation uses the Foundry account that her Claude Code uses.